Anthropic's article "Building AI agents for financial services" (October 30, 2025) lists some regulatory considerations that need to be part of the architecture of an AI agent used in finance. The first is SOC 2 and PCI DSS compliance for AI data processing workflows. The second is evidence-based validation of risk assessment accuracy. The third covers documentation requirements for audit trails of the decisions an AI makes.